A developer is documenting the architecture of a podcast-research assistant that carries show notes from one episode's research to the next. His diagram labels each API call with its data handling status, and he is unsure which call the labels for the note-keeping part belong on.

The note-keeping is a fit for Claude's memory tool, which stores and retrieves files under `/memories` across conversations. Its zero data retention and HIPAA eligibility apply to requests to the Messages API endpoint `/v1/messages` that use the `memory` tool, so that is the call to label. For those requests, zero data retention is Eligible with restrictions applying to Covered Models, and HIPAA is Eligible. The show-note files sit in client-side storage, where his application runs the operations Claude requests and he controls how long the data is kept.